**Catching a value of 40 in a field that requires 100 or more**

An integer field declared with `minimum: 100` goes to Claude without that constraint when an SDK helper transforms the schema for structured outputs. Should a response hold 40 in that field, the place where it gets tested against the limit is your own code, using the original schema and every constraint in it. That test is response validation, the last step of transformation in Claude SDK helpers. It happens only with a helper that validates responses, so confirm that yours does before relying on it.